# Decision Guide: Building a Roadmap Around Strategy or Metrics

When a user asks for a roadmap from scratch, the roadmap-update skill in Anthropic's Product Management plugin tells Claude to settle three things. The first is the timeframe: a quarter, a half or a year. The second is the preferred format: Now/Next/Later, quarterly columns or OKR-aligned. The third is the list of initiatives to include. For teams that want the roadmap to show its reasons, the skill describes two frameworks connected to OKRs (Objectives and Key Results).

**Do you need to show strategic alignment?** Consider Quarterly Themes. The roadmap is arranged around 2-3 themes per quarter, each standing for a strategic area of investment; the skill's examples are "Enterprise readiness", "Activation improvements" and "Platform extensibility". The specific initiatives planned are listed beneath each theme, and the themes should map to company or team OKRs. According to the skill, this layout makes it easy to explain why the team is building what it builds, and it works well in planning meetings and executive communication.

**Does your organization run on OKRs?** Consider the OKR-aligned roadmap. It begins from the team's OKRs for the period. Under each Key Result go the initiatives that will move that metric, each with its expected impact on the Key Result. The skill says this creates clear accountability between what is built and what is measured, and that it is good for ensuring every initiative has a clear "why" tied to measurable outcomes.

The two differ in how directly they use OKRs. Quarterly Themes links themes to OKRs, while the OKR-aligned format maps the roadmap items themselves directly to them.